# Why some Claude Code plugins are never flagged as unused

A theme, output style, monitor, or workflow does its job without a tracked invocation, so Claude Code leaves plugins that include one out of its idle list. How a plugin arrived matters too: one passed with `--plugin-dir`, loaded from a skills directory, turned on through managed settings, or mounted from a seed directory is skipped. So is any plugin the user favorited. The list in question is the **Not used recently** header on the **Installed** tab of `/plugin`.